`isSessionError()` identifies an error event in a Claude Managed Agents session stream read with the Anthropic Java SDK (beta namespace). The branch that handles it records the error and contains no `break`, since work in the session can stay open after an error has been reported. The loop then moves on to the next event as usual.

```java
if (event.isSessionError()) {
    System.out.println("\n[Error]"); // work can stay open, so keep streaming
}
```